A computer science student is building a session-joining tool for a class project. The web address is right and the sound server is running, yet startup on his new Linux laptop still fails with code 7. He suspects a settings file he never created.

He is probably right. The Zoom Video SDK for Linux needs the file `~/.config/zoomus.conf` to exist, and the Zoom plugin's troubleshooting guide lists a missing copy as one of the reasons `sdk->initialize(initParams)` returns error 7 (Invalid_Parameter). The file must contain a `[General]` section with one setting:

```
[General]
system.audio.type=default
```

He creates `zoomus.conf` in `~/.config`, puts those two lines in it, and runs the program again. The guide's other two causes of error 7 are a domain other than `"https://zoom.us"` and PulseAudio not running.